Who performed an action determines how the Compliance API Activity Feed reports it. When your own organization calls the API, takes an admin action or reads from the Compliance API, standard Activity Feed event types cover it. When an Anthropic employee manually views your retained covered prompts or responses, the entry is an `anthropic_access` activity. Only the second case belongs to Access Transparency.